`r.iter_bytes()`, `r.iter_text()` and `r.iter_lines()` are iterators over the body of a `.with_raw_response` result, exposed directly on it from version 1.x of the `anthropic` Python SDK. `r.json()` arrives with them. On async clients the usage is:

```python
data = await r.json()

async for chunk in r.iter_bytes():
    ...
```

Code from 0.x reached these features through `r.http_response`, as in `r.http_response.json()` or `r.http_response.iter_bytes()`. Those forms still work in 1.x and do not have to be rewritten.